Accessibility and Screen recording are the two macOS permissions that Claude for Mac asks for the first time a user records a skill in Cowork. Accessibility allows mouse and keyboard tracking, and Screen recording gives visibility of the screen. macOS may ask the user to restart Claude. Before recording, the user should also update to the latest version of Claude for Mac. Recording a skill, in which Claude builds a skill from a demonstrated task, is offered on the Pro, Max, Ultra, and Team plans.